Getting a refreshed token from your servers to an agent takes two pieces that you provide. In Linked billing, part of the Claude Platform OAuth beta, the back end obtains each new OAuth access token for a customer and sends it across a channel of your own construction. On the other end, code in the sandbox receives it. That code has to run as the same user as the agent, and it stores the token in a directory named `credentials` whose mode is `0700`.